**Translating a working JSON tool entry into HCL**

An online bookshop has a nightly report agent whose tool settings exist as JSON. The engineer moving it into the shop's Terraform code assumes the `type` and `name` fields carry over unchanged.

The shape differs. With the Terraform provider, the built-in toolset of Claude Managed Agents (beta) goes in the `tools` argument of an `anthropic_beta_agent` resource. The toolset identifier and each tool name are written as keys rather than as `type` and `name` fields. A shell-only agent looks like this:

```hcl
tools = [
  {
    agent_toolset_20260401 = {
      default_config = { enabled = false }
      configs = [
        { bash = { enabled = true } },
      ]
    }
  },
]
```

Here `default_config` sets the baseline for every tool to off, and the `configs` entry overrides it for `bash`. Disabling a single tool follows the same pattern, as in `{ web_fetch = { enabled = false } }`.